`^H` is one of the sequences a terminal can send for the Backspace key, and Claude Code interprets it differently by operating system. On Windows, Claude Code treats a Backspace that arrives as `^H` as Ctrl+Backspace, the shortcut that deletes the previous word. Two Windows cases are exempt from that reading: when `TERM_PROGRAM` is `mintty`, and when `TERM` is `cygwin`. On macOS and Linux, Claude Code takes `^H` as plain Backspace.